For a year's worth of pet grooming bookings, a salon chain's bot has driven the booking screen with mouse and keyboard. It uses Claude Opus 5.5 on Amazon Bedrock without trouble, but a copy pointed at the first-party Claude API is rejected.

The bot's computer use tool is `computer_20251124`, and acceptance of that version depends on the platform. Bedrock still takes it for Claude Opus 5.5, Claude Sonnet 5.5, Claude Fable 5.2 and Claude Mythos 5.2. On the Claude API and Google Cloud, Opus 5.5 and Sonnet 5.5 accept only `computer_toolset_20260801` (GA, no beta header), so the copy must switch to that toolset. Fable 5.2 and Mythos 5.2 reject `computer_20251124` everywhere outside Bedrock.

Going back to `computer_20250124` is a dead end for three models: Sonnet 5.5, Fable 5.2 and Mythos 5.2 reject it on every platform.